A data-analytics company already runs agent sandboxes on its own machines, with workers that take jobs from the hosted Claude Managed Agents service. It has now installed a self-hosted server as well, and the infrastructure engineer is budgeting time to build a second fleet of workers.

A second fleet isn't required. A team that already runs self-hosted sandboxes with the hosted service can use the same workers with a self-hosted Claude Managed Agents server. They don't switch over automatically, so the engineer has to reconfigure them to point at the company's server.

The engineer should finish this before sending real traffic. On a self-hosted server, a session starts even without a worker and stalls with no error at the first call that needs one, so each environment needs a worker polling it.